How does a Ruby or Java integration on Claude Platform confirm that removing a customer's Enterprise Frontier Safeguards (EFS) eligibility mark took hold? It retrieves the user profile and looks for `nil` in Ruby or `Optional.empty()` in Java, usually visible within seconds. Python and Rust show `None`, and the general form is `null`. If 10 minutes pass with a value still set, some features might remain active, which calls for contacting the Anthropic account team. The field to read is `programs.efs`, or `Programs.Efs` in C# and Go.